**Units of measure in Claude for Manufacturing**

The shared guidance of Anthropic's Claude for Manufacturing plugin, `absent-is-not-zero.md`, warns that "units differ and nothing announces it." Its examples are each versus box of twelve, inches versus millimetres, and pounds versus kilograms. Skills are told to detect the unit-of-measure column and flag a mismatch rather than silently summing across it, on the grounds that a total computed across two units is not a total.